**Any gotchas with summarized thinking on the 5.6 models?**

*About to build a reasoning sidebar on Claude Opus 5.6, maybe Claude Sonnet 5.6 too. What should I design around?*

Plan for two behaviors of `display` `"summarized"` on both Claude Opus 5.6 and Claude Sonnet 5.6.

First, a thinking block can come back empty, even in a response that ends normally. Give the sidebar an empty state, and send the block back as usual, because its signature makes it valid.

Second, in a stream each summary arrives only after the reasoning ends. No request setting changes that timing, so keep the stream open. If the sidebar needs content during the wait, the Claude API has two betas: a streamed estimated token count for progress, and thinking titles, requested in place of summaries.